Kenji just joined an architecture practice. A colleague mentions that Claude can dig up old Slack discussions for her, and he wants the same thing in his own claude.ai account.

He needs to connect the Slack connector, which lets Claude in claude.ai search the workspace's channels, direct messages, and files. The practice is on a Team plan (Enterprise also qualifies), the Claude app in Slack is installed, and an Owner has enabled the connector for the organization. Each member still connects their own account.

Kenji goes to **Customize > Connectors** in claude.ai (claude.ai/customize/connectors). **Customize** is the page that holds connectors, skills, and plugins. He finds **Slack** and selects **Connect**. He can tell that the connection succeeded because the **Connect** button changes to **Disconnect**.